A new `ReviewExpiryDays` value (`review_expiry_days` in Terraform), the number of days until Safety Case files and team responses expire, covers files already in your Amazon S3 bucket for Enterprise Frontier Safeguards (EFS, beta). Lowering it can therefore expire older files and remove earlier versions. Terraform adds a rule of its own: pass `review_expiry_days` on every apply, because an apply that lacks it returns to the default of 2,555 days.